**Q: Zoom Mail API: how do I fetch a file attached to an email?**

Send a GET request that names the mailbox, the message and the attachment in the path:

```
GET /emails/mailboxes/{email}/messages/{messageId}/attachments/{attachmentId}
```

The operation ID is `get_email_attachment`, summarized as "Get the specified attachment for an email". The Mail reference in the Zoom plugin, a partner-built Claude plugin in Anthropic's knowledge-work-plugins repository, lists it as the only operation under the Messages.Attachments tag of the Zoom Mail API. The path is relative to the base URL `https://api.zoom.us/v2`, and you fill in three values: `{email}`, `{messageId}` and `{attachmentId}`.